**Am I right that WRTN is more than a character-chat app and also covers things like work tools?**

Yes. WRTN, a consumer AI aggregator in South Korea and Japan that uses Claude, brings together AI services in three domains: companionship, entertainment and productivity. According to Anthropic's case study on the company, that spread lets it meet a wide range of needs, running from personal AI assistants to creative writing tools and productivity enhancers. The case study says that concentrating on these three areas positions WRTN to benefit from growing demand for AI-powered solutions in daily life and at work across Asian markets.